Marketing cookies on Anthropic's websites help the company market its Services more effectively to users whom Anthropic, its service providers and its business partners believe may be interested in using them. They also help supply Anthropic with aggregated reporting and let it know when marketing content has been shown to a person. Marketing cookies are not necessary to deliver Anthropic's Services.